Picture a Claude API request in which `get_weather` and `search_files` both carry `defer_loading: true`. At the outset, neither definition is in the context of `claude-opus-5-6`. The model starts with only the tools that weren't deferred, along with a tool for looking up the rest. If the user asks about the weather in San Francisco, the model needs an additional tool and searches for one. The lookup tool it uses is Claude Platform's tool search tool.